**Q: I'm showing live subtitles in a Zoom Video SDK for Web app and I'd like to style unfinished text differently from settled text. How do I get the text, and how do I know which kind I have?**

The live transcription event `caption-message` fires when transcription text is received, and its boolean `done` field marks the difference: true means final text and false means interim text. The `source` field says whether the text is a `'caption'` or a `'translation'`. The events reference in the partner-built Zoom plugin for Claude shows the full payload:

```typescript
client.on('caption-message', (payload: {
  msgId: string;
  text: string;
  userId: number;
  displayName: string;
  source: 'caption' | 'translation';
  language: string;
  done: boolean;  // true = final, false = interim
  timestamp: number;
}) => {});
```

The words are in `text`, and your styling can branch on `done`.